**Troubleshooting: Claude API median latency improved, but the slowest tasks did not**

*Symptom.* After lowering effort, moving to a faster model or turning thinking off, p50 (the median task time) and p90 fell, yet p99, the time of the slowest tasks, is still unbounded.

*Explanation.* This is the expected pattern. Effort, model selection and disabling thinking shorten the typical task and its p90, and none of them puts a ceiling on the slowest tasks. That job belongs to a different group of levers: limits, retries and hedges.

*First step.* Find out why the slow tasks are slow before picking anything, because the cause determines which lever fits. Read the recorded slow tasks and note what happened in each: a loop that kept calling, a reply that ran long, a call that stalled.

*If a limit fits.* Match it to the problem. Count calls when looping is the risk, tokens when replies are overlong, and seconds when someone is waiting on the result.

*Follow-up symptom: a new stop changed nothing on the dashboard.* A stop is a limit that code or the API enforces without the model seeing it, such as `max_tokens`, a cap on calls or a task timeout. Placed above what healthy tasks need, it rarely shifts p50 or p90. A dashboard that shows only those two percentiles will therefore make a working stop look useless. Evaluate it on the worst case.